**Claude finished a job in a Slack thread and things went quiet. I've got a follow-up now. Is that thread dead, so I need to start a new one?**

The thread isn't dead, so reply right there. After a Claude Tag session posts its result, a quiet period follows. During that period the sandbox, the temporary working environment where Claude did the work, is released, while the Slack thread itself persists. A new reply in the thread rebuilds the sandbox and starts the loop again: Claude works through the request with the channel's access and posts the new result in that same thread.